**Q: Scripting with `claude -p` and the Agent SDK. How does a revoked or expired OAuth token surface, and is there a code to match on?**

Yes. In Claude Code's non-interactive mode (`-p`) and in the Agent SDK, the structured error code is `authentication_failed`. The message text takes one of three forms:

```text
Failed to authenticate: OAuth token revoked. Please log in again or contact your administrator.
Failed to authenticate: OAuth token revoked. Set CLAUDE_CODE_OAUTH_TOKEN to a new token from `claude setup-token`, or unset it and run `claude auth login`.
Failed to authenticate. API Error: 401 OAuth access token has expired ...
```

The first two report a revoked token, and the third reports an expired one. An interactive Claude Code session words the same problem differently, for example `OAuth token revoked · Please run /login`.